A freelance developer has two clients. A nonprofit wants an assistant that shows up in its own Zoom board meetings and answers in the chat, while a trade newsletter wants quiet transcripts of meetings run by other organizations. She has to pick an approach for each.

The Zoom plugin's Meeting SDK Bot (Linux) guide gives criteria. It recommends a Meeting SDK bot, a real participant built on the Meeting SDK, when you need to interact with the meeting (chat, reactions), need local recording control, want to be visible in the participant list, or are processing your own meetings. The nonprofit fits three of these.

It recommends an RTMS bot, an invisible read-only service, when you only need to observe or transcribe, want minimal resource usage, prefer invisible operation, or are processing external meetings. The newsletter's job fits that list.